Escalation to your Anthropic account team is the next step when a fix for an MCP tunnel in Claude Enterprise doesn't work. Review your log lines first, because logs can hold sensitive data. Then send the tunnel ID and domain, the time of the failure, the log lines, and the output of the tunnel client's `doctor` command. On a Helm install named `mcp-tunnel`, that command is the following, with a pod name in place of `<pod>`:

```bash
kubectl -n mcp-tunnel exec <pod> -c tunnel-client -- \
  /tunnel-client doctor --config /etc/tunnel-client/config/tunnel-client-config.yaml
```